# Where each Compliance API key repair takes place

A team that runs a Claude Compliance API integration can save time by recording in advance which page, and sometimes which person, handles each key problem. Two key types are involved: the Compliance Access Key (`sk-ant-api01-...`) and the Console Admin API key (`sk-ant-admin01-...`).

| Situation | Repair | Place |
| --- | --- | --- |
| A Compliance Access Key was disabled | Re-enable it | `claude.ai/admin-settings/api-access`, which is **API** under **Organization settings** |
| A Console Admin API key was disabled | Re-enable it | The Admin keys page, `platform.claude.com/keys/admin-keys` |
| A key that works across all organizations was disabled, and the parent organization is enrolled in Centralized Management | A parent organization owner re-enables it | The API keys page, `admin.claude.com/api-keys` |

All three rows begin with the same response, a 401 reading `API key has been deactivated.` The third row names a specific role, so the team should know who its parent organization owner is.

Some problems cannot be repaired on the existing key and call for a new one:

- **Deletion.** A deleted key produces the same deactivated message, but it cannot be restored.
- **A damaged stored secret.** `API key is invalid.` can result from a value that was truncated or altered when stored. First check the value the client sends against the saved secret. If the saved copy itself is wrong, create a key, because the full secret is shown only once.
- **A missing scope on a Compliance Access Key.** Scopes, the permissions a key carries, are fixed at creation for this key type. Adding one means creating a key with that scope selected.